**Q: My team wants Claude to crunch numbers from an uploaded spreadsheet and make a chart. Do we have to build our own execution backend for that?**

No. The Claude API offers the code execution tool, which gives Claude a secure, sandboxed container. Inside it, Claude can run Bash commands and create, view and edit files, including writing code. Data analysis, visualizations, complex calculations, system commands and processing of uploaded files all happen directly within the API conversation. In the Python SDK, you add the tool like this:

```python
client = anthropic.Anthropic()

response = client.messages.create(
    model="claude-opus-5-6",
    max_tokens=4096,
    messages=[
        {
            "role": "user",
            "content": "Use the code execution tool to calculate the median of [12, 7, 31, 18, 4]",
        }
    ],
    tools=[{"type": "code_execution_20250825", "name": "code_execution"}],
)
```

The tool is not eligible for zero data retention, and container data is kept for up to 30 days.